The head of a payment-review team has a growing queue of flagged transactions. She wants software to gather the evidence and recommend a verdict, leave the risky calls to her staff, and keep a record of every decision beside the transactions themselves.

The Claude Cookbook's end-to-end fraud-review agent has this shape. A Claude Managed Agent reviews each flagged transaction and grounds its recommendation in MongoDB retrieval signals built from vector, full-text, hybrid and graph pipelines. Those signals are exposed as host-side custom tools, the cookbook's Path A, meaning that the team's own Python process runs the database queries and returns the results. On risky cases the agent pauses for a human through the native `requires_action` gate. Decisions and an append-only audit trail are written back to the same MongoDB Atlas cluster, so one database serves as both retrieval engine and system of record.